Two things puzzle Tomás, a contractor on a game studio's build tooling. In his Claude Code terminal session he can see a list of rules for unattended work, but some of them refuse to be edited. He also can't tell which file received the rule he added a minute ago.

He is looking at the **Auto mode** tab of `/permissions` in the Claude Code CLI, which shows the rules and `environment` entries for the classifier that reviews tool calls in auto mode. Claude Code displays entries from two origins as read-only there: managed settings and the `--settings` flag. His locked rows come from one of those.

Every change he does make on the tab is saved to his user settings file, `~/.claude/settings.json`, so his new rule is in that file. The tab itself appears only when auto mode is available to the session.